**Email to a colleague starting a trial of self-hosted Claude Managed Agents**

Hi Priya,

You asked what to line up before you try the server on Docker Compose.

Access comes first. It's requested through the Anthropic account team. If you already belong to a Claude Console organization that has been given access, you only need to sign in to the Claude Console and switch to that organization.

Once you've extracted the archive, find `compose.config.yaml` next to `docker-compose.yml`. That one YAML file holds the server's settings on Compose. At the top of the archive there is also `cma-server.example.yaml`, which has annotations on the common keys and is worth reading before your first edit.

Please keep credentials out of the settings file entirely. The server takes them from environment variables, or from the identity that your cloud attaches to the host.

After an edit, run these two commands from the directory that holds the file:

```bash
docker compose restart cma-server
docker compose ps cma-server
```

Don't skip the second one. The restart reports success even when the server can't start, so `healthy` in the `ps` output is the evidence you want.

If `healthy` doesn't appear, suspect the keys you just typed. A key that the server doesn't recognize blocks startup, and the error tells you where in the file that key sits. A misspelling is fixed by correcting the file and restarting. When the server rejects a setting that Anthropic's self-hosted documentation shows, the answer is to upgrade the server.

Tell me when you have a healthy container, and we can plan the next step.

Daniel